Separate caps for searching and for fetching are possible in a single Claude Messages API call, because the limit is written on each tool definition. In the Python SDK request below, Claude may search up to 3 times and fetch up to 5 times, and citations are turned on for fetched content. The setup needs only two entries in `tools`: one named `web_search` and one named `web_fetch`.

```python
client = anthropic.Anthropic()

response = client.messages.create(
    model="claude-opus-5-6",
    max_tokens=4096,
    messages=[
        {
            "role": "user",
            "content": "Read the README from the anthropics/anthropic-sdk-python repository",
        }
    ],
    tools=[
        {"type": "web_search_20250305", "name": "web_search", "max_uses": 3},
        {
            "type": "web_fetch_20250910",
            "name": "web_fetch",
            "max_uses": 5,
            "citations": {"enabled": True},
        },
    ],
)
```